**Q: What's the license on "AI Fluency for creative work"? And does Anthropic hold the copyright alone?**

The Claude Academy course "AI Fluency for creative work" is released under the CC BY-NC-SA 4.0 license. Anthropic is not the sole copyright holder: the course is copyright 2025 Rick Dakan, Joseph Feller, and Anthropic. Dakan and Feller are the two professors who created the AI Fluency Framework, on which the course is based, and they developed the course in partnership with Anthropic.